On a shared game project, Oskar finds one Claude Code plugin distracting, but his teammates like it. The repository's shared `.claude/settings.json` file turns it on, and he doesn't want to switch it off for the whole team by accident.

The Claude Code VS Code extension handles this case. Oskar types `/plugins` in the prompt box and uses the toggle on the plugin's row in the **Plugins** tab. Because the project's shared `.claude/settings.json` turns the plugin on, the extension asks him first and offers two choices:

* **Disable for me** turns the plugin off only for him.
* **Disable for everyone** changes the shared `.claude/settings.json` file.

Since his teammates want to keep the plugin, Oskar selects **Disable for me**.